Priya, a freelance web developer, forked a demo coding agent for a client's app, and the step that should publish a preview of each build kept failing. Her project's infrastructure stack had its own name, and the workflow was looking for a different one.

The demo is Anthropic's riv2025-long-horizon-coding-agent-demo repository, built for the AWS re:Invent 2025 demo and now archived. Its LEARNINGS.md audited the GitHub Actions workflows and marked two hardcoded values in `deploy-preview.yml` as must-fix:

- the top-level `env.AWS_REGION`, set to `us-east-1`
- the CDK deploy step's `--stack-name canopy-app-stack`

The second explains Priya's failure. That stack name is specific to the Canopy demo project, so any project whose AWS CDK stack has a different name fails to deploy the preview. Both values have to change for a new deployment.